A weekly compliance scan is a typical job that should happen on time whether or not anyone remembers to launch it. Claude Managed Agents meets that need by letting the agent open its own sessions according to a cron schedule. The beta feature that provides this is called scheduled deployments. To set one up, change it later or review which runs have already happened, a developer uses the Claude API's Deployments API.